The `at-` prefix marks three of the 21 tools in Cotality's MCP server, the Claude marketplace listing that gives access to Cotality's property and location intelligence. The three are:

```
at-get_property_analytics
at-get_property_climate_risk
at-get_property_roof_age
```

As their names indicate, they concern a property's analytics, its climate risk and its roof age respectively.